**Q: After years of negotiating software deals, I've found that big SaaS vendors barely move on their standard terms. Does the claude-for-legal review share that view?**

It does. The saas-msa-review skill, which reviews subscription agreements in the commercial-legal plugin of Anthropic's claude-for-legal repository, says: "SaaS vendors, especially large ones, negotiate their paper about as willingly as airlines negotiate ticket terms." Here "paper" means the vendor's own contract terms. Because of that reluctance, the skill tells Claude to pick its battles, and to pick them according to the team's playbook, which is the set of positions recorded in `~/.claude/plugins/config/claude-for-legal/commercial-legal/CLAUDE.md`.